**Q: I heard Anthropic had some kind of year-end recap session on Claude launches. What was it called and when was it set for?**

You are probably thinking of the live webinar "Claude Rearview Roadmap Review: December 2026." Anthropic scheduled it for December 17, 2026, from 1:00 to 2:00 PM PT. The plan was for the Anthropic product team to look back at what had shipped and to explain what each change means for an organization's admins and its users. The featured speaker listed for the event was Steph Soderborg, who works in Product Strategy & Operations at Anthropic.